**How long are the lessons in AI Fluency for Scientists? Mostly reading?**

They're short, and mostly not reading. Each lesson in the Claude Academy course AI Fluency for Scientists (beta) takes between 2 and 7 minutes. Most of them are hands-on exercises that you carry out in Claude. "Try speaking out loud," for example, is a 5-minute lesson in which you dictate a work problem to Claude for two minutes and then read its response. Even the longest lesson tops out at 7 minutes, so one fits in a brief gap in your day.